Core Maintainers of the Model Context Protocol (MCP) project have limited bandwidth, so the project grows by handing authority to Maintainers and to the Leads of Working Groups and Interest Groups, each within a clearly defined scope. A second concern comes from the number of organizations that contribute: people from outside Anthropic should be welcome, and mechanisms are needed to guard against organizational capture. Both points are among the motivations recorded in SEP-2148, the "MCP Contributor Ladder" created on 2026-01-15.